Linked billing on the Claude Platform (beta) lets a third-party platform choose who pays on each request: the platform itself or the end customer. With that choice, a platform can pass Claude API costs on to its customers, or it can cover some features itself, by product or by instance.